A release manager at a small game studio inherits the team's Claude setup and wants to know which GitHub repositories Claude may change and which it may only read. The Claude API's beta organization endpoints for Claude Tag answer this with Get Bundle Repositories:

```
GET /v1/organizations/claude_tag/bundles/{bundle_id}/repositories
```

A Bundle grants Claude write access or read-only access to GitHub repositories, and `{bundle_id}` identifies the Bundle to inspect. The call returns those repositories by their current names.

The response has two gaps that the manager should keep in mind. Access to a personal account's repositories is not returned, and neither is access that Claude's GitHub App cannot use now. A repository missing from the result may therefore fall into one of those two groups.